The Message Batches API caps each batch by request count and by size. One batch of Claude Messages API requests, submitted to `POST /v1/messages/batches` for asynchronous processing, can hold up to 100,000 requests or up to 256 MB. A workload that goes beyond either figure does not fit in a single batch and has to be divided among several.